**Questions and answers on what `anthropic_beta_workspace` returns**

*Which values does this data source of the Anthropic Terraform provider return?*
Its read-only attributes describe the Workspace in several groups. Identity and labels come from `id`, `name`, `display_color` and `tags`. Lifecycle comes from `created_at` and `archived_at`. Encryption comes from `compartment_id` and `external_key_id`. The remaining three are `data_residency`, `inference_data_privacy` and `user_profile_id`.

*How are the dates formatted?*
Both `created_at` and `archived_at` are RFC 3339 datetime strings. A Workspace that is not archived has `null` in `archived_at`.

*What is `display_color`?*
It is a hex color code, the one that represents the Workspace in the Anthropic Console.

*What can `tags` contain?*
The attribute is a Map of String holding user-defined key-value pairs. Keys beginning with `anthropic` are not allowed.

*What does a value in `user_profile_id` mean?*
It is the ID of the user profile attached to the Workspace. Each inference request sent through such a Workspace has to name that profile. A null value means no profile is attached.

*Are all parts of `inference_data_privacy` always filled in?*
No. When Terraform reads this attribute, which depends on `efs-2026-10-01` being in `betas`, it includes `safeguards_storage` whether or not the organization has External Storage enabled. Each of the other nested attributes carries a value only when its corresponding feature is enabled.